**Think I've found a provider bug. Which detail from the error output matters most?**

*New to the Anthropic Terraform provider. The failure prints several fields and I don't know which ones the maintainers want.*

Include the request ID. When the API returns an error, the provider prints four pieces of information: the error's message, the error's type, the endpoint that was called, and the request ID. The message and type tell you what went wrong, and the endpoint tells you where.

To report the problem, open an issue in the provider's GitHub repository at https://github.com/anthropics/terraform-provider-anthropic/issues and put the request ID in the report. Copy it from the provider's output for the failed call.